**Troubleshooting: Claude Code has no `EnterWorktree` or `ExitWorktree` tool**

*Symptom.* During a Claude Code session you ask Claude to "work in a worktree", and it can't. Normally that request makes Claude call the `EnterWorktree` tool to create a git worktree, a separate working directory on its own branch. The same tool lets Claude hop from one worktree to another under `.claude/worktrees/` by passing the target path, leaving the earlier worktree untouched on disk.

*What to check.* See whether the setting `permissions.blockWritesOutsideWorkingDirectories` is on. With it on, Claude Code either removes both worktree tools or refuses calls to them.

*Workaround for interactive sessions.* Create the worktree at launch instead of mid-session:

```bash
claude --worktree
```

*Workarounds for background sessions.* Claude Code refuses a background session's edits in your main checkout until that session calls `EnterWorktree`, and with the key on the session doesn't have the tool. Any one of these options lets it edit:

- Launch it with `claude --bg --worktree`.
- Set `worktree.bgIsolation` to `"none"`.
- Have Claude edit in a worktree created with `git worktree add` under the directory where the session started.

*Getting the tools back.*

1. Run `/status` in the session to see which setting sources it loaded.
2. Delete `permissions.blockWritesOutsideWorkingDirectories` from every file that sets it, not just the first one you find.
3. Restart Claude Code.

If the key comes from managed settings, take the question to your administrator and ask whether the policy should change.